`"work_queue_stats"` is the `type` of the object that the work-queue `stats` call returns for a Claude Managed Agents self-hosted environment. Its shape is:

```
{type:"work_queue_stats", depth, pending, oldest_queued_at, workers_polling}
```

The call is available as `client.beta.environments.work.stats(environment_id)` in the SDK, `GET /v1/environments/{id}/work/stats` over REST, and `ant beta:environments:work stats` in the CLI. It uses `x-api-key` with the `managed-agents-2026-04-01` beta header and should be made from outside the worker host, so agent tool calls never see that key.